Priya runs the platform team at a logistics company. Dispatchers want Claude, working in their Slack channels, to look up shipments in an internal tracking API. Her first idea was to create an API key that never expires and paste it into Claude's settings, but she dislikes leaving a permanent key outside her own systems.

Claude Tag supports a gateway for this case: a service Priya runs between Claude and the tracking API. Each request Claude sends to it carries a short-lived, signed identity token that names her organization and the agent making the call, an agent being Claude's identity in one Slack channel. Her gateway verifies the token, decides what that particular agent is allowed to do, and passes the request on using credentials that she holds. Claude stores no long-lived credential for her systems.